**Making a gateway accept only your Okta application's tokens**

Suppose Claude Desktop users sign in through Okta, and your LLM gateway must confirm who sent each request. The gateway needs to know where Okta publishes its keys, which application the token was issued for, and who issued it. Those answers go in the gateway's JWT validation. Point the JWKS URL at `https://YOUR_ORG.okta.com/oauth2/v1/keys`, unless you run a custom authorization server, in which case copy `jwks_uri` out of its metadata document. Enter the Okta client ID as the audience. For the issuer, repeat the **Issuer URL** configured in the Claude Desktop app.